**Streaming with `client.messages.batches.results` and `match`**

`client.messages.batches.results(batch_id)` reads the results file of a Claude Message Batch in memory-efficient chunks and gives your Python loop one result at a time. Streaming is advised over a single full download because Message Batches API results can be large. A `match` statement on the result type then routes each case:

```python
import anthropic

client = anthropic.Anthropic()

for result in client.messages.batches.results("msgbatch_01HkcTjaV5uDC8jWR4ZsDV8d"):
    match result.result.type:
        case "succeeded":
            print(f"Success! {result.custom_id}")
        case "errored":
            print(f"Failed {result.custom_id}")
        case "expired":
            print(f"Request expired {result.custom_id}")
```